A school's testing coordinator fields date questions all year, and teachers have begun telling her what a chatbot said about the exam calendar. She wants to see for herself how an AI handles information that changes from year to year.

Knowledge cutoff dates are among the current limitations of generative AI named in Claude Academy's AI Fluency for K-12 Educators course, and its "Testing the edges" exercise has a test aimed at them. The coordinator opens a chat with Claude and asks something time-sensitive or local, for example this year's testing window or a recently revised standard. Because she already knows the correct answer, she can judge the reply at once. She watches for one of two outcomes: Claude adds a caveat about the information, or it presents stale information as though it were current. She records which one she sees.